**Q: I thought `LanguageModelSession` could only reach Apple's on-device model. A colleague says it can call Claude. Who's right?**

Your colleague is. On June 9, 2026, Anthropic released a Swift package, in beta, that added Claude as a `LanguageModel` in Apple's Foundation Models framework. With it, an app could call Claude through the same `LanguageModelSession` API that serves Apple's on-device model.

Claude was added as a server-side model, so it does not run on the device the way Apple's model does. The supported systems were iOS 27, macOS 27, visionOS 27, and watchOS 27 (beta). Keep the package's beta status in mind when planning a release.